**"Request Minimum Scopes Needed" for Zoom apps**

"Request Minimum Scopes Needed" is the first best practice in the OAuth scopes-architecture guide of the partner-built Zoom plugin, part of Anthropic's knowledge-work-plugins GitHub repository. It advises a Zoom app to ask only for the scopes (API permission strings) it needs and to avoid broad admin access when that access is not needed. Scopes ending in `:admin` apply account-wide. The guide contrasts two requests:

```javascript
// ❌ AVOID: Requesting broad admin access when not needed
scope: "meeting:write:admin user:write:admin recording:write:admin"

// ✅ PREFER: Request only what you need
scope: "meeting:read user:read"
```